In a cURL command for the Claude API, `x-api-key` is the header that authenticates the request, and its value is the developer's API key. The usual pattern exports the key as the environment variable `ANTHROPIC_API_KEY` and lets the shell expand it inside the double-quoted header argument. This call to Claude Opus 5.6 shows both steps:

```bash
export ANTHROPIC_API_KEY="your-api-key"

curl https://api.anthropic.com/v1/messages \
  -H "Content-Type: application/json" \
  -H "x-api-key: $ANTHROPIC_API_KEY" \
  -H "anthropic-version: 2026-10-21" \
  -d '{"model":"claude-opus-5-6","max_tokens":16000,"messages":[{"role":"user","content":"Hello"}]}'
```